**Generating the CA inside the deployment**

Having the Claude Enterprise MCP tunnel stack produce both its CA and the `mcp-proxy` server certificate comes with one trade-off: the CA key lives in the deployment. The setup component does the work and registers the CA over the beta tunnel certificate API. It needs a credential from the Owner, so the engineer must ask for one. This path is the **Setup token** option, chosen only after both own-certificate options have been ruled out.